Drafting the fact section of a brief calls for a narrative in date order with citations to the record. One way to get that skeleton is to keep just the events tagged 🔴 Key and the relevant ones tagged 🟡, then write them as prose, giving each event or tightly linked cluster its own cited paragraph. That is the format of the statement-of-facts variant, abbreviated SoF, which `/chronology` produces on request. The skill is in the litigation-legal plugin of Anthropic's claude-for-legal GitHub repository.